**The `variables` object**

`variables` declares the URL template variables, the `{curly_braces}` placeholders in `url`, for a remote Model Context Protocol server in the MCP Registry (currently in preview). It is an object inside the `remotes` entry of `server.json`, and each key is a variable name:

```json
{
  "type": "streamable-http",
  "url": "https://{tenant_id}.analytics.example.com/mcp",
  "variables": {
    "tenant_id": {
      "description": "Your tenant identifier (e.g., 'us-cell1', 'emea-cell1')",
      "isRequired": true
    }
  }
}
```